A release manager runs a git push inside a sandbox, and the push is refused. The explanation his team wrote shows up in the error output, with question marks where the accented letters were.

Anthropic Sandbox Runtime (srt) produces this on purpose. The explanation comes from `network.deniedDomainReasons`, which maps a `deniedDomains` entry to a reason. A client that authenticates to srt's proxy, as the `GIT_SSH_COMMAND` that srt injects does, gets the reason on any port as the status phrase of the `403` that answers its CONNECT. That command, and many an HTTP client, prints the status phrase.

In that position the reason is cleaned and cut as in the violation line, and every non-ASCII character becomes `?`, because clients disagree on how to read one in a status line. Writing the reason in plain ASCII avoids the substitution.